An online tutoring startup installed its agent server months ago and has ignored updates since. The engineer who inherited it has drafted a plan to install each missed version in order, one weekend at a time, and isn't even sure which version is running now.

That staircase is unnecessary. A self-hosted Claude Managed Agents deployment on any release earlier than 0.20.0 can go straight to 0.20.0, with no need to install the releases in between. This holds on both Kubernetes and Docker Compose.

To learn the current version, the engineer should find the archive that the deployment was installed from, because the release number is part of its file name. That number tells the engineer how far back to go through the upgrade guide's per-release "From" changes, which still need to be applied.